A procurement lawyer is asked to sit in on the review of a chatbot that the company plans to buy. He wonders what he will actually receive at the end, and whether any of it will come back to his desk.

The `aia-generation` skill, part of the ai-governance-legal plugin in Anthropic's anthropics/claude-for-legal repository, ends an AI impact assessment with three things. The first is the assessment document itself. The second is a conditions list, which goes with the skill's recommendation with conditions. The third is a set of handoff flags that point to follow-up work: a privacy PIA, the assessment of whether personal data is handled lawfully, and vendor review if needed. A vendor review flag is the part that concerns him, since vendor AI contract review is the plugin's listed workflow for procurement and legal staff.